**Before I propose the Anthropic Rust SDK to my team, are there version constraints or stability caveats I should put in the design doc?**

Two belong in it. The first is the compiler floor: the Anthropic Rust SDK, the Rust library for the Claude API, requires Rust 1.94.1 or later, and Anthropic's Rust code samples are written for the latest stable Rust version. The second is maturity. The SDK is in beta, and until it reaches version 1.0, a minor release is allowed to include breaking changes. Your plan should therefore check that developer machines and CI run at least 1.94.1, and should treat each pre-1.0 minor upgrade of the `anthropic` crate as something that may require edits to your code.